Scheduled tasks copied into Claude Desktop have retained their files and folders since v2.42304.0 (2026-10-15). If device management enabled the import and the organization is not under the HIPAA restriction, tool approvals for unchanged local MCP servers carry over with the tasks too, and a user's instructions for Claude and Cowork are offered in Settings > Import. These were improvements to the import from Claude (third-party).